After linking his payments account, a furniture maker sees balances and customers he doesn't recognize. He remembers there being two similar options and may have picked the wrong one. The invoice-chase skill in Anthropic's small-business plugin explains that two Airwallex connectors exist. The one named airwallex reaches the production account at `mcp.airwallex.com/mcp`. The one named airwallex-developer provides the sandbox plus docs. The plugin declares the production one, which is the one the owner wants.

If the owner connected the developer connector by mistake, every figure is sandbox data and not the business's real account. The skill tells Claude to say so and stop. For the furniture maker, the run would end with that explanation, and no reminders would be built on sandbox figures.